**Worked example: a pilot of Claude Code managed from the Enterprise Admin Console**

An admin at an organization that has a parent organization picks a small group to pilot console management of Claude Code in the terminal and in VS Code. The connection's sign-in flow isn't `broker`, and the movable settings are already in the console.

**Credentials.** The old `managed-settings.json` supplied cloud credentials in `env`, which the console can't do. This team uses neither identity-provider sign-in to an Amazon Bedrock proxy nor in-app Google, Workforce Identity, or Entra ID sign-in, so each developer needs their own credentials. The **Connection** page names an AWS profile, and the admin confirms that the profile is already on every pilot computer. The same rule would hold for a credentials file or helper script.

**Claude Desktop.** Once the file is gone, its rules stop applying in Desktop's Code sessions unless a **Desktop 3P** field sets them. The pilot computers run Claude Desktop 19.56994.0, so restrictions in the console's JSON continue to apply there.

**The switch.** Under **Organization settings > People > Permission policies**, the admin opens the group's policy, turns on **Allow sign-in from Claude Code in terminals and IDEs** in the **Claude Code** section, and clicks **Save changes**.

**Removal.** The admin deletes the file and its drop-in files, keeps the Claude Desktop configuration profile, and sends sign-in instructions at once.

**A miss.** One developer sees `Signed in to the organization` and `The organization's settings won't apply on this computer, because the computer's own managed settings take priority.` A drop-in file was overlooked. Her own API key has also stopped working, which either `claude auth logout` or finishing the removal resolves.

**Rollout.** After checking that settings apply, the admin turns the switch on for everyone under **Organization settings > Products > Claude Code** and clicks **Save changes**.